**I'm curious how much fast mode is costing us, ideally per model. Can the Claude API tell me that?**

It can, through the beta Get Cost By Dimension endpoint, `GET /v1/organizations/analytics/cost`. The `speeds[]` filter limits the report to `fast` or `standard` inference mode, and `group_by[]=model` breaks the result out per model:

```
GET /v1/organizations/analytics/cost?starting_at=2026-09-01T00:00:00Z&speeds[]=fast&group_by[]=model
anthropic-beta: analytics-usage-cost-2026-08-24
```

All models are included unless you list specific ones in `models[]`. To compare the two modes side by side, drop the `speeds[]` filter and add `group_by[]=speed`. You need an API key with the `read:analytics` scope or an Admin API key, and the endpoint isn't available to organizations with HIPAA readiness enabled.